Revoking a certificate authority (CA) on a Claude Enterprise MCP tunnel takes effect at once: any install still using that CA sees its requests fail immediately. The failures last until an Owner adds the CA again or the CA is replaced. Adding it again carries a strict limit, in that a CA whose key could be exposed must never be added back, which leaves replacement.